**Plugin hooks in Claude Code**

Hooks in a Claude Code plugin run as shell commands at points in Claude Code's lifecycle, for example before or after a tool call. Command hooks have your full user permissions. Claude Code runs hooks outside its sandbox, because the sandbox and permission rules cover Claude's tool calls rather than code a plugin runs by itself. To see the command each hook runs, read `hooks/hooks.json` in the plugin's directory before you install the plugin.